The chat panel a game studio's tools programmer built shows three separate bubbles when Claude writes one sentence and then opens two files. She expected a single bubble per reply and suspects a duplication bug.

Nothing is duplicated. The Claude Agent SDK, in Python and TypeScript, emits one `AssistantMessage` per content block in Claude's response. A content block is one piece of the response, such as text or a tool call, and every `AssistantMessage` holds exactly one. A reply with a sentence and two `Read` calls therefore produces three messages. The final text-only response, which ends the loop, also arrives as an `AssistantMessage`.

To rebuild one bubble per reply, she can group by message ID, because all messages from the same response share it. Counting `AssistantMessage` objects counts content blocks, so it overstates the number of replies whenever a response has several blocks.